In Anthropic's small-business plugin, the grow-pipeline skill distinguishes verified contacts from inferred ones, meaning prospects whose email address was inferred rather than confirmed. Claude is told to flag each inferred contact and to get the owner's approval for that group separately from the verified group. The skill also forbids sending to inferred addresses in the same batch as verified addresses.